Personal and project skills in Claude Code each live in their own directory: `~/.claude/skills/<skill-name>/` for a personal skill and `.claude/skills/<skill-name>/` for a project skill. Deleting that directory removes the skill. Claude Code drops it from the `/skills` menu in the current session. Content that Claude Code already loaded from the skill is a separate matter and follows the skill content lifecycle.